**I build MCP servers that show interactive pages in Claude Desktop. If a user switches off one of my server's tools for Claude, is my page locked out of it too?**

In Code, no. For third-party (3P) deployments, Claude Desktop v19.28495.1 (2026-12-15) changed interactive pages from MCP servers so that a page in Code can use its own local server's tools that the person switched off for Claude. Tools that the organization blocks stay blocked.

The release made two other changes to these pages. A page can load from websites that only its server's resource list names. And in Code, a page can send Claude a message each time the person presses Allow once.